**A teammate set `user_profile_id` on one of our Claude Platform workspaces. I figured that makes it a default, so we can drop the header. Right?**

No, it acts as a requirement. Setting `user_profile_id` in Create Workspace or Update Workspace attaches a user profile (the `uprof_` record for one end customer) to that workspace. From then on, every inference request through the workspace must carry that profile's ID. The Claude API rejects a request that sends no ID, and it also rejects one that sends a different profile's ID.

Keep passing the attached profile's ID, which the Python SDK sends as the `anthropic-user-profile-id` header:

```python
message = client.messages.create(
    model="claude-opus-5-6",
    max_tokens=1024,
    messages=[{"role": "user", "content": "Hello, Claude"}],
    user_profile_id=profile_id,
)
```